`TOOL_CATEGORIES` is a Python list in each breakout's `config.py` in Anthropic's agent-sdk-workshop. It names the categories of Agent SDK tools from the shared library that the breakout uses. Once a tool has been written and registered in `tool_library.py`, listing its category here and re-running the breakout makes the tool live.

```python
TOOL_CATEGORIES = ["knowledge", "notifications"]
```